**Q: Am I right that Claude asks my permission to save a portfolio only once per conversation in `/pre-meeting`, not every time?**

Yes. The `/pre-meeting` skill in Anthropic's Claude for Financial Advisors plugin tells Claude to ask before the first save to the portfolio analytics platform (for example BlackRock Advisor Center) and to save only with your agreement. The plugin has no tool that deletes a saved portfolio, so whatever is saved stays in your library, and like every other write in the plugin it waits for your consent. The request comes once per conversation rather than once per save. After you agree, later saves in that conversation go ahead without asking, and Claude's closing chat message still names each one.